# Two network allowlists for the Claude for M365 add-ins

Claude for M365 is the set of Claude add-ins for Excel, PowerPoint, Word, and Outlook. The domains that a firewall must admit depend on how users sign in and where inference, the processing of prompts into responses, takes place.

The **Anthropic API (1P)** list applies when the organization signs in with Claude accounts and inference goes to `api.anthropic.com`. The **third-party platform (3P)** list applies when sign-in uses Microsoft Entra ID and inference goes to an LLM gateway, Amazon Bedrock, Vertex AI, or Microsoft Foundry.

| Always required in 1P | Always required in 3P |
| - | - |
| `pivot.claude.ai` | `pivot.claude.ai` |
| `claude.ai` | `claude.ai/api/` |
| `appsforoffice.microsoft.com` | `appsforoffice.microsoft.com` |
| `ajax.aspnetcdn.com` | `ajax.aspnetcdn.com` |
| `api.anthropic.com` | `login.microsoftonline.com` |
| `hcaptcha.com`, `*.hcaptcha.com` | |
| `assets-proxy.anthropic.com` | |

Other domains are conditional: they depend on the features and the connection path in use.

Both columns begin with `pivot.claude.ai`, the add-in host. Under 3P it delivers the task pane UI and handles analytics and telemetry. Under 1P it does those jobs and three more: icon search through Microsoft's icon service, skill downloads, and the WebSocket relay for dictation audio.

The role of `claude.ai` also shifts. A 1P deployment uses it for Anthropic OAuth sign-in and for feature-flag evaluation. A 3P deployment needs `claude.ai/api/`, which evaluates feature flags without sign-in.

In 1P, `api.anthropic.com` does more than serve the Claude inference API. File uploads, code-execution containers, each user's list of MCP connectors, and diagnostic traces all go through it.